A research analyst sitting in on a colleague's setup sees small numbers in square brackets throughout the sample answer and wants to trace each to a document and page.

Anthropic's Claude for Financial Advisors plugin provides for that in its onboarding example for CAISey, CAIS's assistant. The rules tell Claude to keep the answer's bracketed numbers and, under the answer, to give each number's citation once. The citations come from that answer's own `citations` list, and they take the form set by "Reading an answer" in the plugin's `ask-caisey.md`:

```
[1] [CAIS citation <citation_id>: <file_name>, page <pages>]
```

Each line pairs a bracketed number with its citation ID, file name and pages, so the analyst can match a number in the text to the entry below it.